# How to add a Docker Compose host to an MCP tunnel in Claude Enterprise

These steps run on a new host that joins an existing MCP tunnel. The "first host" is the one that was set up first. Before starting, meet the Docker Compose prerequisites, including this host's IP allowlist entry and outbound connections. Don't run setup or schedule certificate renewal here.

**1. Create the deployment directory.** Fill in `.env` with the tunnel ID, tunnel domain and image digests from the first host's file.

```bash
mkdir -p mcp-tunnel/config && cd mcp-tunnel
cat > .env <<'EOF'
TUNNEL_ID=tnl_01...
TUNNEL_DOMAIN=abc123.tunnel.anthropic.com
PROXY_IMAGE=us-docker.pkg.dev/anthropic-public-registry/images/tunnel-gateway@<gateway-digest>
TUNNEL_CLIENT_IMAGE=us-docker.pkg.dev/anthropic-public-registry/images/tunnel-client@<client-digest>
EOF
sudo install -d -m 0700 -o 65532 -g 65532 data
```

Choose another install name if a tunnel stack on this host already runs from `mcp-tunnel`.

**2. Bring over the first host's files.** Copy `docker-compose.yaml`, `config/`, `data/tls.crt` and `data/tls.key`.

**3. Protect the TLS files.** Set owner `65532` and mode `0600` on both, and delete any copy made for the transfer.

**4. Store a connect token.** Ask an Owner or Primary Owner for a connect token named for this host. Run this from the deployment directory:

```bash
(
  sudo -v && printf 'Connect token: ' && read -rs TOKEN; echo
  [ -n "$TOKEN" ] && printf %s "$TOKEN" |
    sudo install -m 0400 -o 65532 -g 65532 /dev/stdin data/connect-token &&
    sudo ls -l data/connect-token
)
```

The listing for `data/connect-token` should show the current time and a size above zero.

**5. Start and test.** Run `docker compose up -d` and check the connection. Then make tool calls through the tunnel until this host's `mcp-proxy` log shows `request completed` with status `200` or `202`.